**If the Compliance API's Security posture endpoint refuses me with its own 429, surely the shared budget is untouched?**

No, it has already been charged. Security posture has a lower limit of its own, keyed to your parent organization like the shared limit of 600 requests per minute. A request that the shared limit lets through then counts against the endpoint's limit, so a refusal at that second stage has still spent one shared request.

Certain 404s count against both limits as well. That happens when:

* Security posture isn't available to the requested organization.
* The Security posture page has been turned off for that organization.
* The endpoint doesn't serve that organization.

Hammering this endpoint reduces the shared budget left for your other Compliance API calls.